To keep parallel boxes on a pitch deck slide lined up, the properties to match depend on how the boxes are placed. Side by side, they share a top position, the same internal padding and, where content allows, the same height. One above another, they share a box width, left margin position, bullet indentation and text start position. Anthropic's Pitch Agent plugin lists these under "Alignment Principles" in `formatting-standards.md`, a reference file of its pitch-deck skill.